**Case study: two connectors, two statuses, two different next steps**

An invoicing company submitted two connectors for sign-up from your connector, the Signing in with Claude beta feature whose dialog box offers **Continue with Claude** to people adding a connector. Anthropic reviews each connector before it turns the dialog box on, and it doesn't email the result. Farah, the engineer on the launch, checked the **Sign-up with Claude** column under **Connectors** on the OAuth app's **Settings** tab in the Claude Console. That column has four values: **Test link only**, **In review**, **Live**, and **Not approved**.

**The invoices connector read Not approved.** Farah contacted Anthropic support to find out why. The status doesn't close the door, because the review can be requested again.

**The reports connector read Test link only.** This value means that the dialog box appears on the connector's test page and nowhere else. It doesn't settle whether the review passed, since an approved connector carries the same label until Anthropic turns on the dialog box. Farah didn't submit it a second time. She asked Anthropic support whether it had been approved.

**Who files the repeat request.** The colleague who sent the original request was on leave, so the team needed a substitute for the invoices connector. A single Claude account has to hold two roles: Admin in the Console organization, and a role that manages the listing in the claude.ai organization that owns it. The company is on an Enterprise plan, and on Team or Enterprise plans that means an Owner or Primary owner. Farah's claude.ai Admin role can't manage listings, and a teammate's custom role might not have worked. The Primary owner, who was also a Console Admin, agreed to make the new request.